**What's the right way to retry when a `wag` credential fails? Spinning up a fresh session should reset everything, I think.**

The normal retry is simpler: send the existing Claude Managed Agents session another message. A fresh session doesn't get around a refusal, though. Once the MCP server's authorization server refuses a grant (the short-lived signed token that identifies your agent), Anthropic backs off before sending another one, and that backoff applies to new sessions as well.

When you need a new token immediately, replace the credential: record its current values, archive or delete it, and create a new `wag` credential. Workload authorization grants are a beta feature available by request.